**I'm enrolled in a commercial bar prep course, but I like the idea of a custom plan too. Can I just follow the course calendar and a full plan from the claude-for-legal study-plan skill side by side?**

The skill is written to prevent that. For a student on a commercial prep course, `/law-student:study-plan` tells Claude to ask a single question, wait for the reply, and have you choose one of two roles for the plan. In supplement, it layers on top of the course. In replace, it takes the place of the course calendar. You can't pick both. Your choice is recorded in the YAML plan as `prep_course_mode: supplement | replace`. The skill's stated reason is burnout: running two full curricula against each other is "how students blow up in week 4."